**`--pixel` with the `OUTCOME_SALES` objective**

`--pixel` is the flag of the QuickDesign CLI's `quickdesign meta publish` command that attaches a Meta pixel id. It is optional, but the QuickDesign skill's Deploy Meta reference recommends it for the `OUTCOME_SALES` objective. According to that reference, a publish with `OUTCOME_SALES` and no pixel goes through, yet it cripples optimization. Available pixels are listed per ad account.

```bash
quickdesign meta pixels --account act_X
quickdesign meta publish … --objective OUTCOME_SALES --pixel 987654 …
```